**Separate model roles in a hillclimb**

`/claude-api hillclimb` involves two model roles. The model under test runs inside the Claude app and produces the outputs that the eval scores. A second role reads the resulting transcripts and proposes the next change. Nothing requires one model to fill both. The diagnosing model can be chosen freely unless the user objects, and giving that work to a stronger model is often worth it.